**Q: I'm writing my first few Claude Code slash commands and saw there's a setting that makes a command run only when a person types it. What sorts of commands is that meant for?**

That setting is `disable-model-invocation: true`, a frontmatter field that keeps the SlashCommand tool from invoking the command programmatically. The frontmatter reference in the plugin-dev plugin's command-development skill names three cases for it:

1. **Manual-only commands**, which require user judgment. Its example is "Approve deployment to production".
2. **Destructive operations**, which have irreversible effects. Its example is "Delete all test data".
3. **Interactive workflows**, which need user input. Its example is "Walk through setup wizard".

The third case looks like this:

```yaml
---
description: Walk through setup wizard
disable-model-invocation: true
---
```